# How to migrate a Windows Group Policy or Intune configuration for Claude Desktop to the Enterprise Admin Console

**1. Export the policy.** If you deploy a `.reg` file, use that file. With Group Policy or Intune, go to a device that has the Claude Desktop policy, open Command Prompt in a folder that doesn't sync to a cloud drive, and run:

```bat
reg export HKLM\SOFTWARE\Policies\Claude claude-policy.reg /y
```

Retry with `HKCU` in place of `HKLM` if no file appears or the console finds no settings in it.

**2. Import the file.** Open **Organization settings > Desktop 3P > Connection** and click **Import configuration…**. Choose the file or paste its text. Review the changes and the list of values the console can't store, such as API keys and bootstrap keys. When the file's connection can't be stored, your saved connection stays. Confirm that the request headers contain no secret, then click **Replace configuration**.

**3. Delete the export.** `claude-policy.reg` contains every value in plain text, including any credential that the policy sets, so remove it once the upload is done.

**4. Complete the configuration.** Settings that vary between groups of users belong in permission policies. Set everything you depend on in the console, since the console's configuration replaces the one from the registry policy.

**5. Remove the registry policy.** Look in both locations:

```text
HKLM\SOFTWARE\Policies\Claude
HKCU\SOFTWARE\Policies\Claude
```

Delete the values instead of blanking them, and do so even for a policy that carries only bootstrap keys. A lone empty `bootstrapUrl` is enough to make the app ignore the admin console and open standard Claude Desktop.